A technical writer spends his whole day in the Claude Desktop app's Code tab and wants warmer tones than the ones it shows. He also uses Claude Code in a terminal and wonders whether one change can cover both.

For the Code tab, the fit is a Claude Code mod, a plugin that changes the interface. He has two ways to get one that sets colors: ask Claude to make it in a local Code tab session, or write it himself with the `makeColors` function, which builds a theme from a few hex colors. Both ways require Claude Code v2.1.324 or later in the Code tab, so he should check the version there before he starts.

His terminal won't change. Claude Code in the terminal keeps its own colors.